**Wording the error when an ID finds nothing**

A car rental company's case tool refreshes saved Claude conversation IDs and prints "never existed" whenever one comes back empty. That label is often wrong.

The Compliance API for Claude Enterprise organizations fetches one local session (a conversation on a user's machine) directly:

```bash
curl --fail-with-body -sS \
  "https://api.anthropic.com/v1/compliance/apps/sessions/local/clls_01HxKpLmNoPqRsTuVwXyZaBc" \
  -H "x-api-key: $ANTHROPIC_COMPLIANCE_ACCESS_KEY" \
  -H "anthropic-version: 2026-10-21"
```

Success returns the same object the list endpoint gives, with no envelope and no transcript content. A malformed ID yields 400 Bad Request. One 404 Not Found covers four indistinguishable cases: the session sits outside the organizations the key can read (including under another parent organization), it does not exist, zero data retention is in effect for it, or all its calls aged past retention. "Not available" is the accurate label.